# Test plan for an Admin API client that reports EFS bucket states

**Scope.** The client lists an organization's customer-owned Amazon S3 buckets for Enterprise Frontier Safeguards (EFS, in beta) and prints the label that the Claude Console would show for each.

**Listing cases**, all against `GET /v1/organizations/external_storage`:

- With no `?limit=`, a page holds 20 results, so a fixture of 21 buckets must trigger a second request.
- The second request must pass the first response's `next_page` as `?page=`.
- The client must not ask for a `?limit=` above 1,000, the largest page size.
- Results arrive newest first, so the first item must not be treated as the oldest bucket.

**Label cases.** The API has four values for `status.type` and the Console has six labels, so six fixtures are the minimum:

| Fixture | Expected label |
| --- | --- |
| `pending_configuration` | Needs setup |
| `available`, `healthy` is `true` | Ready |
| `active`, `healthy` is `true` | Active |
| `available` or `active`, `healthy` is `false` | Failed last check |
| `draining`, no delete begun | Draining |
| `draining`, `removal_started` is `true` | Deleting |

**Field cases.** `healthy` (did the latest check pass) and `last_checked_at` (when it ran) belong to `available`, `active` and `draining`, so the client must handle `pending_configuration` without them. It should read `removal_started`, the flag that a delete has begun, only on `draining`. A further fixture pairs `draining` with `healthy` set to `false` and expects **Draining**.

**Out of scope.** These tests can't show that a real bucket works, since `healthy` can stay `true` after a failure when the daily check reaches no result.